Wanting to be thorough, a developer of a warehouse inventory Q&A tool drafts a Python client setup that supplies both the Azure resource name and the complete address. For Claude in Microsoft Foundry, the Foundry client's `resource` and `base_url` parameters are mutually exclusive, so one has to go.

Given `resource`, the SDK constructs `https://{resource}.services.ai.azure.com/anthropic/` itself. Given `base_url`, the full address is supplied directly. These two Python SDK setups point at the same place:

```python
import os
from anthropic import AnthropicFoundry

key = os.environ.get("ANTHROPIC_FOUNDRY_API_KEY")

# Option 1: resource name
client = AnthropicFoundry(api_key=key, resource="example-resource")

# Option 2: full base URL
client = AnthropicFoundry(
    api_key=key,
    base_url="https://example-resource.services.ai.azure.com/anthropic/",
)
```

The inventory tool keeps a single option and replaces `example-resource` with its own Foundry resource name.